**Why would Claude Code's auto mode block a git command that throws away my changes?**

This can follow from a speed change in Claude Code 2.1.329 (November 19, 2026). That release changed auto mode, one of Claude Code's permission modes, to run `git status` less often, so that most requests wait less in large repositories. The side effect named with the change is that a git command that discards changes may be blocked until the working tree is checked.

So in a large repository you should see shorter waits on most requests, along with an occasional block on a git command that would discard changes, lasting until that check of the working tree has happened.